A veterinary clinic's triage chat added one nested setting that governs how Claude's earlier reasoning is bound to a conversation. The Claude API refuses it as if the setting did not exist: a 400 reading `block_binding: Extra inputs are not permitted`.

The field `thinking.block_binding` exists, but it belongs to a beta. The API recognizes it only when the request also carries the `anthropic-beta` header value `thinking-binding-controls-2026-08-01`.

```
anthropic-beta: thinking-binding-controls-2026-08-01
```

Whether that header helps depends on the platform. Where the thinking-binding controls beta is offered, sending the header clears the error. Where it is not offered, the developer removes `block_binding` from the request and uses strip-and-retry instead: cut the offending thinking blocks out of the history and send the request again.